Between lunch and dinner service, a food-truck owner asks Claude for a ballpark of his federal income tax so he knows how much cash to set aside. He gives no details about his finances beyond the business profit.

For a rough estimate like this, the tax-season-organizer skill in Anthropic's Small Business plugin tells Claude to apply a single effective rate, meaning one percentage for the whole calculation. The default is 22% for most small-business owners, used unless the user gives more information. Claude must also note the assumption explicitly in the output, in keeping with the skill's rule that assumptions are always surfaced so the accountant can adjust them. If the owner later supplies more about his situation, the 22% default no longer has to stand. Like the other rates in the skill's `calculation-assumptions.md` file, it is a 2025 tax-year figure.